Is it worth a sprint to rework how a farm-machinery troubleshooting app changes instructions mid-chat? Its conversations hold entire service manuals, and the manager wants dollar figures first.

Anthropic measured this on the Messages API with Claude Fable 5.1, Claude Opus 5.5 and Claude Sonnet 5.5. The test used a cached conversation of about 100,000 tokens that included the model's first reply with its thinking, and each change was sent both ways:

- Editing the system prompt cost up to $1.26 USD, about 25 to 50 times the cost of the same text as a mid-conversation system message.
- Changing effort at the top level cost up to $1.02 USD, 20 to 40 times the cost of changing it in a message.
- Either change sent in a message cost at most $0.026 USD.

The in-message forms keep the prompt cache. Per-message effort is in beta, and model support for both forms varies.